**Can we retire the child organizations' analytics keys now that we have a parent key?**

Keep them. In Claude Platform's usage and cost analytics API (beta), a parent organization's key reports across its child organizations, but two jobs still need each child organization's Analytics API key.

The first is any report that groups or filters by tag, whether a project tag (`claude_project`) or a chat and session tag (`claude_apps`). With the parent key, that request returns a `400` error because each organization has its own tags. The second is looking up project names: the parent key can't call Get Chat Project Usage or Get Project Usage, so the names have to come from calls made with the child keys.